**My first Claude Managed Agents session finished and I have no idea what the agent did along the way. Where do I look?**

Open the session viewer in the Claude Console. It lets you look at a Claude Managed Agents session and see what the agent did. Alongside it there are per-session usage totals, which tell you what the agent used.

The two answer different questions about the same run. When a result surprises you, go to the session viewer to review the agent's activity. When you want to know how much a run consumed, check the usage totals, which are reported for each session.